Context, in a Claude chat, means everything Claude reads before it replies. It has three parts: the message the user sends, the rest of the conversation, and any files attached to the chat. The Claude Academy course AI Fluency for Scientists (beta) defines the term this way in its lesson "Give the AI the right context."